**Four beliefs about Claude prompt cost, checked against measurements**

The findings below come from representative benchmark evals of Claude-powered apps. They name no single model version, so confirm them on your own eval.

**"A long prompt is an expensive prompt."** Length predicts cost poorly. Longer text that set off no action turned out to be nearly free, provided it was cached. Uncached text does not get that pass. Spending follows the extra actions a prompt triggers.

**"Removing instructions the model ignores is an easy saving."** It saves nothing worth counting. An ignored instruction is dead weight, and dead weight costs almost nothing while cached. Such an instruction can be recognized in existing transcripts: count the artifacts it demands (plan-file writes, for example), take away the marker's occurrences in the prompt itself, and see whether the result sits near zero.

**"If the edit changed behavior as planned, it paid off."** One 650-character directive did exactly what its authors predicted and still only tied on cost. The directive travelled with every request, and those added tokens canceled what the new behavior saved.

**"A brevity cap is free money."** A brevity cap is an instruction that limits reply length, and shorter replies are precisely where its saving comes from. That makes it a trade against reply quality, which the app's owner should decide knowingly. Put the change in median reply length beside the cost figure whenever the saving is reported.